**Porting checklist: taking a C# tool's error handling to Go, Java or PHP**

A tool written for the beta tool runner in Anthropic's C# SDK has a recognizable layout. This checklist helps when rebuilding it on another SDK's tool runner, the helper that runs tools on Claude's behalf.

**1. Inventory the C# tool.** A `BetaRunnableTool` has three members:

- `Name`.
- `Definition`, a `BetaTool` with a name, a description and an `InputSchema`. The schema's `Properties` is a `Dictionary<string, JsonElement>`, filled with values such as `JsonSerializer.SerializeToElement(new { type = "string" })`, and `Required` lists the mandatory fields.
- `Run`, an async delegate receiving `(toolUse, cancellationToken)`.

The tools enter as the second argument of `client.Beta.Messages.ToolRunner(messageCreateParams, [getWeatherTool])`, and `await runner.RunUntilDoneAsync()` completes the loop.

**2. Locate the error path.** Look in `Run` for a catch block that throws `BetaToolError` with custom text. That text is what Claude reads on failure, and the port should preserve it.

**3. Go target.** Returning an error from the handler makes the runner produce a tool result with `is_error: true`, which you cannot currently intercept before it is sent. Catch the error inside the handler and return a result holding your message.

**4. Java target.** Interception is not currently supported here either. A thrown exception is turned into an `is_error: true` result automatically, so catch it within the tool's function and return content of your own.

**5. PHP target.** An exception from the `run` closure is caught and delivered to Claude with `is_error: true`. The runner does not currently show you tool results before appending them. Plan for the manual `pushMessages()` pattern if the error content has to be inspected or replaced.

**6. Logging.** Outside Python, no SDK logs a failed tool, so catch and log the exception inside the ported tool function.